Legacy harness scaffolding that adds separate verification steps should come out when the model is Claude Opus 5. A harness is the surrounding code that runs the model as an agent, and an older one may include its own stage for checking output. Claude Opus 5 verifies its work without being asked, so that stage leads to over-verification in the same way an explicit verification instruction in the prompt does. Removing it reduces wasted tokens, and quality does not drop.